`get-qodo-rules` is one of the two core skills in the Qodo Skills plugin, which connects Claude Code to the Qodo platform. The skill fetches a team's coding standards from the Qodo API. It then applies those standards during three kinds of tasks: code generation, refactoring, and review. The plugin's other core skill is `qodo-pr-resolver`.